Teams still running a 4-series Claude model can control an agent's tool calls without moving to a later model, provided the ID is a supported one. For Haiku, that ID is `claude-haiku-4-5-20251001`. For Sonnet, it is `claude-sonnet-4-6`. For Opus, the choices are `claude-opus-4-5-20251101`, `claude-opus-4-6`, `claude-opus-4-7`, and `claude-opus-4-8`. These six make up the 4-series support for permission policies in the Claude Managed Agents beta.